The "bound to a different conversation" error is a 400 error from the Messages API. It relates to a check that the Claude API runs when a thinking block is sent back: the system prompt, the tools, and the messages before that block must be unchanged. On Claude Sonnet 5.6, a request that fails the check returns this error by default. Claude Sonnet 5.5 might accept the identical request, so check whether the code edits earlier turns before switching models.